**Q: Could you walk me through what a host does between "use this skill" and the instructions reaching the model, for skills served over MCP?**

For a skill with a manifest (the list of file URIs, digests and sizes), the MCP Skills extension flow runs like this once server capabilities are discovered:

1. The model or the user selects the skill by server and URI.
2. The host reuses an entry from `skills/list`, or calls `skills/get` if it has only a URI.
3. It retains that entry.
4. It obtains any required user approval for the skill and manifest.
5. It reads `SKILL.md` with `resources/read`.
6. It verifies byte size, digest and frontmatter.
7. It loads the verified instructions into the model with their server origin.

Selection and approval are host interactions, while the host's MCP client sends the protocol requests.